"Can we answer 'partly'?" asks a reviewer at a game-modding community tool, whose internal tracker offers five outcomes for flagged chats.

In Enterprise Frontier Safeguards (beta), the answer is no. When Anthropic sends a Safety Case, a request to investigate a set of messages, the team's response file carries a top-level `determination` for the Safety Case as a whole. It takes one of two values, so the tracker's outcomes must map onto them:

- `violation` requires `policy_categories` with one to four categories that the team confirmed, and no value may appear twice.
- `no_violation` takes no categories. Leave `policy_categories` out or send an empty list.

```json
{
  "schema_version": 1,
  "case_id": "rvc_01Hq3Zt8KpWv5NcR2yLbXs7D",
  "submitted_at": "2026-11-25T16:02:10Z",
  "determination": "no_violation",
  "policy_categories": []
}
```

Separate judgments on individual messages belong in the optional `verdicts` list.